Tomás maintains a home-built relay that forwards his studio's Claude Code traffic to Amazon Bedrock, and he wrote it to convert every stream into server-sent events. One artist's machine, running a Claude Code build older than v2.1.208, reports `API Error: Truncated event message received`. Updated machines report that the Bedrock streaming response has content-type `"text/event-stream"` when `"application/vnd.amazon.eventstream"` was expected.

Both messages come from the same misconfiguration. Before v2.1.208, it surfaced as the truncated-event error, and only after the whole response had been buffered. An intermediary that re-emits the stream as server-sent events, as his relay does, is a common cause.

To fix it, Tomás removes the conversion and configures the relay to pass the `InvokeModelWithResponseStream` response body and its `Content-Type` header through unmodified.